In `daily-production-report`, a Claude for Manufacturing skill, the `safety:` lines printed by the lockout script `pulse_compute.py` lead both the reply and the page. They appear word for word without the prefix, even when the request picks sections. The script reads files only. The skill therefore tells Claude to add, above those lines, one line for each other machine that a CMMS (maintenance system) connector or a diagnosis in the conversation puts on *The lockout list* or *Down or under repair*:

```
Lock out <machine> before anyone works on it. Precaution, not a finding: <record> on <date> records "<its words>".
```